**Stop**

Stop is the Claude Code hook event that executes when the main agent considers stopping, and the plugin-dev hook-development skill says to use it to validate completeness. Its decision output has three fields, with `decision` set to "approve" or "block":

```json
{
  "decision": "approve|block",
  "reason": "Explanation",
  "systemMessage": "Additional context"
}
```

The skill's example prompt verifies that tests ran, the build succeeded and questions were answered. It returns 'approve' to stop, or 'block' with a reason to continue.